A ticketing marketplace handles heavy Claude traffic during concert on-sales through its long-standing direct Anthropic account. An engineer plans to point all of it at the new AWS-billed setup on Friday, assuming the same throughput will be waiting.

That assumption needs checking first. A new Claude Platform on AWS organization is placed on the Start tier, the rate limit tier assigned to new organizations. Before any production traffic moves, the engineer should look at the new organization's rate limits and compare them with the on-sale peak.

If they fall short, the place to ask for higher limits is the Claude Console, since Anthropic manages rate limits and quotas on this platform. In the meantime the existing organization can keep carrying load, because both organizations are able to serve traffic in parallel.